# Design note: triage Claude Desktop SSH setup failures by machine

A Claude Desktop SSH remote session involves two machines: the device, where the app runs, and the host, where Claude Code runs. When SSH connects but the app can't place or start the remote server (the SSH helper) or the engine, a help desk saves time by deciding which machine to examine.

## Collect the details, not just the title

Causes without a dedicated card are grouped under `Couldn't copy Claude Code to <host>` or `Couldn't install Claude Code on <host>`. Ask for the text under **View details**, then match the bracketed code or how the message begins.

## Fixes on the device's side

- `Couldn't prepare the deploy locally` with `[ENOSPC]` or `[EDQUOT]`: a disk or quota is full, so free space on the device.
- That same opening with a network code such as `[ETIMEDOUT]`, or the code `[DOWNLOAD_FAILED]`: check the device's connection.
- A recurring `[DOWNLOAD_BUSY]` (`Try again in a few minutes`): find out whether a proxy limits downloads from `downloads.claude.ai`.

## Fixes on the host

- `[ENOSPC]` or `[EDQUOT]` with any other opening: free space in the SSH user's home directory.
- `[SFTP_UNAVAILABLE]`: turn on `Subsystem sftp` in `sshd_config`.

## Host problems diagnosed from the device

Two codes have tests that run in a device terminal. For `[SFTP_NOT_STARTED]` (`SFTP doesn't start on <host>`), run `sftp` with the same host, see what stops it, and review the settings and files that the message names. For `[EXEC_NO_INPUT]`, pipe text through SSH with your own user and host:

```bash
echo hi | ssh user@build01.corp.example.com cat
```

A host whose commands get input prints `hi`.